**What kind of bank is bunq, and how big is it?**

bunq is Europe's second-largest neobank. Ali Niknam founded it in 2012, and it was built to serve people and businesses with an international lifestyle. According to Anthropic's customer story about bunq, the company serves 20 million users across Europe, and those users spend, save, budget and invest through one app. That scale matters for how bunq uses Claude, Anthropic's AI model: the same story says traditional support models could not keep up with 20 million users who speak different languages and have different banking needs.